**Can I tell my manager that every session gets reviewed?**

*I believed that once risk detection is on in self-hosted Claude Managed Agents, nothing slips past it.*

That would overstate it. A check, meaning one run of risk detection over your sessions, has a defined scope and three limits:

| Boundary | Value |
| --- | --- |
| Agents | Only those that an administrator selected |
| Age of a reviewed session | 28 days |
| Session size | Very large sessions are skipped |
| Spend | $2,000 USD a day at list prices |

An accurate summary for your manager is that checks cover the selected agents' sessions from the last 28 days, leave out very large sessions, and are subject to a daily spend limit. Selecting agents takes the `admin` role.